**The life of one custom tool call under Claude Managed Agents async tools**

A custom tool is one that the client's code runs. In a session created with async tools, each call to it passes through the stages below.

1. **Announced.** An `agent.custom_tool_use` event arrives with an `evaluated_permission` value. The client acts on it at once, even if the session is `running`.
2. **Sorted.** With `allow`, the event itself is the signal to start. With `deny`, the call is never run. With `ask`, the client decides and sends a confirmation:

```python
client.beta.sessions.events.send(
    session.id,
    events=[{"type": "user.tool_confirmation", "tool_use_id": call.id, "result": "allow"}],
)
```

3. **Confirmed.** Sending `allow` does not start the tool. The start signal for an `ask` call is the server's echo of the confirmation. The `ask` value is not special to custom tools: any tool-use event can carry it, and the client allows or denies each one when it arrives.
4. **Recorded.** The call's event ID is saved before anything runs. More than one idle event can list the same call, including one in progress, and this record prevents a second run.
5. **Running.** A slow tool runs in the background so that the loop continues to read the stream. Other calls may be running at the same moment, so anything that the tools share, such as a cache or a file, needs a guard.
6. **Answered.** The result is saved and only then sent as a `user.custom_tool_result` event. Both records go in storage that outlives the client. Each call gets at most one result.